**Questions and Answers: Pricing Work with the Flume Plugin for Claude**

*What comes with the plugin?*
Flume's Claude marketplace page lists two included components. The component named Flume connects to mcp.tryflume.ai, and the second component is flume-search.

*When is flume-search supposed to be used?*
According to its description, flume-search applies when a person wants to buy, source or price ceramic or porcelain floor and wall tile, or vinyl flooring, for any project in the US. The vinyl types it names are LVT, LVP, SPC and WPC. A request for tile or vinyl that resembles a photo also falls within its intended use.

*Can the plugin price more than one item at a time?*
Yes. The listing says that Flume prices whole spec lists, finish schedules and bid packages.

*What can be saved?*
Users can save two kinds of things to Flume projects: products and instant quotes.

*Is there a way to reach the company?*
The plugin can send pricing requests to Flume's sales team, and it can send that team messages too.

*How might these pieces combine on one job?*
Consider an estimator preparing a US project that calls for porcelain floor tile and LVP flooring. Both materials sit within the stated use of flume-search. The estimator could have the plugin price the full finish schedule, save the selected products to a Flume project, and then send a pricing request to Flume's sales team.